**Improving an artifact instead of an app**

Many rounds of edits can go into a component that is not connected to what the eval runs, or chase a headline figure that was aggregated incorrectly. In either case the effort on the Claude-powered app ships nothing. Two proofs ahead of the first round prevent this: evidence that the tuned mechanism is wired in, and a recalculation of the headline from raw per-case results. Starting without them is climbing on an untrustworthy eval.